**Where the `outc_` ID of a Managed Agents outcome comes from**

The server, not the client, generates the ID of an outcome in a Managed Agents session (beta, Claude API). After a client defines what the agent should produce, the session records an echo that repeats the client's `description` and supplies the new `outcome_id`, which starts with `outc_`. A client that matches evaluation events to outcomes needs this value, because the `span.outcome_evaluation_*` events and the session's `outcome_evaluations` list both reference it. The echo carries the type `user.define_outcome` and can be fetched with List Events:

```
GET /v1/sessions/{session_id}/events?types[]=user.define_outcome
```